An agent that operates a computer through Claude has to match its tool version to its model and platform. With Claude Opus 5.6 or Claude Sonnet 5.6, the `computer_20251124` tool is unsupported everywhere, even on Amazon Bedrock. With Claude Opus 5.5, and with Claude Sonnet 5.5 on the Claude API and Google Cloud, computer use requires the newer toolset, whose name is `computer_toolset_20260801`.